The web fetch tool, which lets Claude retrieve full content from webpages and PDF documents, works with streaming on the Claude Messages API. When streaming is enabled, fetch events arrive in the same stream as the rest of the response. That stream pauses while the content is being retrieved. Once the fetch has run, the results are streamed and Claude's response continues.